**Q: Rate-limit errors during an eval: retry or ignore?**

Retry. The audit checklist in Anthropic's eval-audit-and-sweep skill, from the "Picking the Right Model" workshop, tells Claude to check whether the harness retries on rate-limit and overloaded responses. Transient errors that go unretried appear as spurious failures, and they can make one model, or one time of day, look systematically worse than another. Retrying comes with a bookkeeping duty as well. The harness should record the retry count for each trial, so that retries can be excluded from latency metrics.